`lam_vm_edr_extension_install_completed`, the event Claude Desktop sends when the install script for an EDR (endpoint detection and response) sensor in Claude's virtual machine exits 0 and the report is accepted, has severity `info`. An OpenTelemetry collector pipeline that keeps only `error` records therefore drops it, while the `error`-severity `lam_vm_edr_extension_install_failed` event passes through. Filter these events on the event name instead of on severity.